Every analyst at Ingrid's research firm uses one shared key for the LiteLLM gateway. She wants each person identified by their Okta account when they use Claude Desktop.

Claude Desktop's gateway single sign-on does this once LiteLLM validates Okta's tokens. The setup requires a LiteLLM Enterprise license, a database and a master key. Ingrid merges these settings into `config.yaml`:

```yaml
environment_variables:
  JWT_PUBLIC_KEY_URL: https://YOUR_ORG.okta.com/oauth2/v1/keys
  JWT_AUDIENCE: YOUR_CLIENT_ID
  JWT_ISSUER: https://YOUR_ORG.okta.com

general_settings:
  enable_jwt_auth: true
  litellm_jwtauth:
    user_id_jwt_field: sub
    enforce_rbac: true
```

`YOUR_CLIENT_ID` is the Okta application's client ID, and the `JWT_AUDIENCE` line is required. Okta identifies users by the `sub` claim, where Entra ID setups use `oid`. With `enforce_rbac: true`, LiteLLM refuses a token that doesn't identify a user. LiteLLM also rejects users who have no user record, so Ingrid must create records or have them created at first sign-in.